**More direction when building something with Claude**

People asking Claude for code, a document, an interactive tool or another such output did more to steer it. In those Claude.ai conversations, goal clarification ran 14.7 percentage points higher than in the rest, format specification 14.5 points higher, providing examples 13.4 points higher and iteration 9.7 points higher. Anthropic's February 2026 AI Fluency Index refers to these outputs as artifacts, and they appeared in 12.3% of its sample.